A new contracts coordinator gets a triage result marking one clause as needing a lawyer's look. He wants Claude to just say whether the clause is fine, and what a sensible survival period is in general.

The nda-review skill in the commercial-legal plugin of Anthropic's claude-for-legal repository rules out both. It sorts NDAs into GREEN, YELLOW and RED, where YELLOW means a lawyer should look at one or two specific things. The skill does not make the call on YELLOW items; it surfaces them for a human. Nor does it state a position on any NDA term. Positions live in the team's configuration file, `~/.claude/plugins/config/claude-for-legal/commercial-legal/CLAUDE.md`, and the skill only lists the categories to check. The coordinator's flagged clause goes to a person, and the team's view on survival periods is found in that file.